Yesterday's terminal window brought the containers up without trouble. Today, in a new window on the same machine, a developer at a print shop finds that `echo $TUNNEL_TOKEN` prints nothing, and he is about to start the stack connecting his job-queue MCP server to Claude.

The empty value matters. The compose file for an MCP tunnel on Claude Platform (research preview) takes `TUNNEL_TOKEN` from the host environment and supplies no default. The export has to be repeated in every fresh shell and after a reboot.

Where the value comes from depends on the install flow. With programmatic access, it is read from a file inside `mcp-tunnel/`:

```bash
export TUNNEL_TOKEN=$(sudo cat data/tunnel-token)
```

In the manual flow, it is the token copied from the Claude Console:

```bash
export TUNNEL_TOKEN='eyJ...'
```